**Quick, small jobs and the risk of under-thinking**

Brief, well-bounded requests where response time counts and deep intelligence does not are the intended use of `low` effort on Claude Sonnet 5. Trouble can start when a moderately complex task arrives at the same setting, because Claude Sonnet 5 may then think less than the problem needs. A developer who cannot raise the Claude API effort parameter for latency reasons can prompt for more care instead, for example with: "This task involves multistep reasoning. Think carefully through the problem before responding."